# How to send instructions and per-turn reminders while keeping the Claude API cache

An agent often needs new instructions partway through a conversation. Because the Claude API prompt cache matches on the exact prefix of the request, the technique depends on how long the instruction should last.

**For a lasting instruction,** leave the top-level `system` field alone and append a system message to `messages[]`:

```json
{"role": "system", "content": "Answer in bullet points from now on."}
```

No beta header is required. Mid-conversation system messages are supported on Claude Opus 5, Opus 5.6, Opus 5.5, Opus 4.8, Claude Fable 5, Fable 5.1, Fable 5.2, Claude Mythos 5, Mythos 5.1, Mythos 5.2, Claude Sonnet 5.6, Sonnet 5.5 and Claude Haiku 5.5.

**For a reminder that covers one turn,** avoid injecting text and deleting it on the next request, since the deletion alters the history and invalidates the cache. Use a turn-scoped system message:

1. Send the beta header `mid-conversation-system-clear-at-2026-08-21`.
2. Append a system message with `clear_at: "next_user_message"`.
3. Leave that message in the transcript on later requests.

This form works on the same models listed above.

**If the beta is not enabled,** put the reminder in a text block after the `tool_result` blocks of the user message. In this Python snippet, `messages[-1]` is the user message that already holds the tool results as a list of blocks:

```python
messages[-1]["content"].append(
    {"type": "text", "text": "Run the tests before reporting success."}
)
```

Earlier copies of the reminder stay in the history. Removing them would change the cached prefix in the same way as the inject-then-delete pattern.